Approved slide outlines, project context and branchable drafts are the working materials that one design plugin in the Claude marketplace says it uses. The drafts are not presented as finished output: the listing states that the user refines them. These claims come from the marketplace description of Superdesign, the plugin for frontend UI, presentation and marketing graphic design on the Superdesign infinite canvas.